**My personal Pro account has Claude's new combined Plugins page, but my work account on a Team plan doesn't. When does each plan get it?**

The Plugins page, which puts plugins, skills, and connectors in one place, reaches plans on different schedules:

- Free, Pro, Max, and Ultra plans have it now.
- Team plans receive it gradually, starting November 30, 2026.
- Enterprise plans receive it in the weeks after that, and it is on by default.

That schedule explains the difference between your two accounts. Because the Team rollout is gradual, November 30 is when it begins, and your organization may see the page later than that date. Once it reaches your plan, the Plugins page is available on the web and in the Claude Desktop app.